One federation rule per managed identity is the layout to use for Azure workloads that call the Claude API through Workload Identity Federation with Microsoft Entra ID. A federation rule matches a token's claims and targets an Anthropic service account. Creating a rule for each identity, rather than a single rule that authorizes several, lets you revoke one workload's access without affecting the others.